The `max_list_cost` cap of a Claude Managed Agents (beta) session `budget` is enforced between model requests. A model request that pushes the running total across the cap completes first, and no new request is issued after it. As a result, the session's final list cost, which is its consumption priced at public list rates, can land a fraction past the cap. With an amount of `"125"` (cents, so $1.25), the final figure can be slightly above $1.25.